**`claude -p` and the Claude Agent SDK have different default system prompts**

`claude -p`, run from the Claude Code CLI, uses the Claude Code system prompt by default. The Claude Agent SDK does not: with no system prompt option set, it uses a minimal prompt that covers tool calling and leaves out the rest, including security and safety instructions. A developer migrating from the CLI to the SDK who wants matching behavior has to set the `claude_code` preset, shown here in TypeScript:

```typescript
systemPrompt: { type: "preset", preset: "claude_code" }
```